A film post-production studio runs its footage-logging agent on `claude-haiku-4-5-20251001` and its scheduling agent on `claude-opus-4-8`. The team wants both to call an asset-management MCP server under their own identities and wonders whether that forces a model change.

It doesn't. Workload authorization grants, the Claude Managed Agents feature that lets an agent call an OAuth-protected MCP server as itself (a request-only beta on the Claude API), support both models. The full list:

- `claude-fable-5-2`, `claude-fable-5-1`, `claude-fable-5`
- `claude-mythos-5-2`, `claude-mythos-5-1`, `claude-mythos-5`, `claude-mythos-preview`
- `claude-opus-5-6`, `claude-opus-5-5`, `claude-opus-5`, `claude-opus-4-8`, `claude-opus-4-7`, `claude-opus-4-6`, `claude-opus-4-5-20251101`
- `claude-sonnet-5-6`, `claude-sonnet-5-5`, `claude-sonnet-5`, `claude-sonnet-4-6`
- `claude-haiku-5-5`, `claude-haiku-4-5-20251001`

Any agent that the studio adds later should be checked against these twenty IDs.